A freelance web designer named Tomasz has bought a Windows laptop with an Arm processor. He runs Claude Code, Anthropic's agentic coding tool for the terminal, and he wants to know whether its desktop commands are offered on this kind of machine.

They are, as of Claude Code 2.1.334. That release added `/desktop` and `claude --desktop` on Windows Arm computers. The first form is a slash command that Tomasz types inside Claude Code:

```
/desktop
```

The second form is a flag that he passes to the `claude` command in his terminal:

```
claude --desktop
```

The 2.1.334 addition concerned Windows on Arm. The following release, 2.1.335, added the same two commands on Linux desktops.